To pass header validation in a TRES Finance bulk transaction upload, a CSV file uses the following line as its header row, copied exactly:

```
Year,Month,Day,Time,Organizational Wallet,Participating Wallet,Network,Direction,Financial Action,Asset Identifier,Amount,Fiat Value,Fiat Currency,Transaction Hash,Transfer ID,Function Name,Method ID
```

The four date and time columns come first, followed by the two wallet columns, and `Function Name` and `Method ID` close the row. This header is specified by the `tres-upload-tx-header-validation` skill in the TRES Finance plugin for Claude Code.